`model.inference_geo` pins where model inference runs in Claude Managed Agents (beta), which is the control for data residency. It is set on the agent, the persisted configuration that sessions reference, as part of the agent's `model` setting. An individual session can also override the value, so the agent-level choice is not the only place where the geography can be specified.